**A stand-in has to be measured again too**

When a Claude API configuration chosen for speed drops below the quality bar in its last eval pass, or exceeds the limit placed on a second wait, another takes its place. The substitute comes from the configurations tied with it, or is the next eligible one, and it is not accepted on earlier numbers: it is run again. This replacement rule applies at the final re-run of a measured latency search.